**I started my session with the `effort` option, raised it later, and now want the original back. Will `effortLevel: null` restore it?**

No. In the TypeScript Agent SDK's `applyFlagSettings()`, a `Query` method for streaming input mode, `effortLevel: null` returns the session to the model's default effort level. It doesn't return to the `effort` option of `query()` or to an `effortLevel` from a settings file. To get your starting level, pass it by name.

`ultracode: null` also resets instead of falling back. It turns ultracode off, as `false` does, and doesn't restore a settings-file value. The session keeps its current effort level, so include `effortLevel` in the same call to change it:

```typescript
const q = query({ prompt: messageStream });
await q.applyFlagSettings({ ultracode: null, effortLevel: null });
```